A subtitle-translation pipeline logs every item that comes back from the Messages API. On Claude Opus 4.7, the log held only translated text. On Claude Opus 5.6 (`claude-opus-5-6`), an unfamiliar item sometimes sits ahead of the translation, though the request asks for nothing new.

That item is a `thinking` block. Thinking is on for every Claude Opus 5.6 request, so any response can start with these blocks, even when the `thinking` parameter is omitted. Claude Opus 4.8, 4.7, 4.6, 4.5 and 4.1 behave differently: on those models, thinking is off unless the request asks for it.

It can't be switched off on Claude Opus 5.6, since `thinking: {"type": "disabled"}` returns a 400 error. The pipeline should pick blocks by their `type` to find the translation, and it can lower the effort level, for example `output_config={"effort": "low"}` in Python, to get less thinking.